Some Claude SDK pages demonstrate extra request fields only at the top level, not inside a list entry. That matters in self-hosted Claude Managed Agents when an agent's MCP server entry must request an agent identity token, the signed JWT that names the agent. The workaround is to send the entire `mcp_servers` list as the extra field. Plain JSON for the request is another option, as is adding the extra field to the entry itself. These steps are needed because the SDK defines neither of the two fields involved, `auth` and `agent_token_header`.